**Stored instructions that vanish when Terraform takes over**

Imagine a Slack channel where Claude Tag already holds instructions, and a new Terraform resource for it lists only `enabled = true`. Applying that resource for the first time erases the instructions permanently. The same holds for any stored channel or workspace setting that goes unlisted, and the clearing can flip whether Claude is on. Two things prevent it in this Claude Enterprise beta: importing the channel or workspace, or repeating each wanted value inside `settings`.